To work out what precedes an async tool's late result (a follow-up `tool_result` for a call first answered with `status: "running"`), look beyond the message that holds it. Content in the `user` message immediately ahead counts as preceding the result too. An application that logs a person's remark as one `user` message and the late result as the next has, in effect, put the remark first. The mechanism responsible is that the Claude Messages API merges consecutive `user` messages.